One line in the quarterly report catches the eye of Grace, a sales enablement lead: Enterprise customers drove most of the revenue. The report, which Claude created in Claude.ai from her CRM data, covers every segment, but Grace trains the reps and wants to know what is making Enterprise work so that the team can repeat it.

She can continue the conversation and ask Claude for a detailed analysis document on that one segment:

```
Take the Enterprise segment data and create a detailed analysis
document. Break down performance by rep, identify which industries
or company sizes are converting best, and analyze deal
characteristics for our highest-value wins.
```

Claude zooms in on Enterprise and examines the findings and their implications. The same kind of request works for another segment of interest, such as Mid-Market or SMB.